What `timeout` measures in the Anthropic TypeScript SDK depends on the kind of request. For a non-streaming request, the Claude API sends the headers only when the response is complete, so the limit spans the whole time Claude takes to respond, and reading the response body counts too. For a streaming request or a file download, the limit applies to the wait for response headers alone. It will not end a stream that has already started.